The term "open" has two definitions for async tools in Claude Managed Agents (beta), where the agent calls tools through short scripts. For a call the rule is brief: it is open until it has a result. For a script there are two ways out of the state. Either the server ends the script, or its code has completed and none of its calls is open any longer.